A reply that settles a proxy question but says nothing about saving the portfolio is handled exactly like a no, since asking again would be a second request. Either way no portfolio is saved to the analytics platform (BlackRock Advisor Center, for example), no analytics run, and the request is not repeated for the rest of the conversation, even in `/portfolio-rebalance-review`. The document then reads as though the platform were unconnected: nothing is marked "pending", no gap line appears, no substitute figures are calculated and no further reads are put on the menu. Anthropic's Claude for Financial Advisors plugin specifies this in its `/pre-meeting` skill.